A log line that shows `[thinking] ` followed by nothing points to the request's display setting. Sonnet 5+, Opus 4.7+, Mythos 5/5.1/5.2 and Fable 5/5.1/5.2 omit thinking text unless asked, which leaves the string from `t.thinking()` empty in Java, where `t` is a thinking block of the Claude API response. The fix is on the request side: build the adaptive thinking config with `.display(...)` set to `ThinkingConfigAdaptive.Display.SUMMARIZED`.

```java
ThinkingConfigAdaptive.builder().display(ThinkingConfigAdaptive.Display.SUMMARIZED).build()
```